Three developers at an agency share a client project built on BlueConic customer data. One works in Claude, one in Cursor and one in VS Code, and their lead wonders whether each of them will need a different connector to look at the client's data.

They won't. The Claude marketplace listing for the BlueConic plugin states that the same BlueConic MCP codebase that works with Claude also works with Cursor, VS Code, and other stdio-based MCP clients, meaning MCP clients that talk to a server over standard input and output.

The lead can therefore standardize on one codebase. BlueConic MCP runs locally, loads the tenant's OpenAPI specification at startup, and exposes BlueConic's read-only GET endpoints as MCP tools, and all three developers can use it from their preferred client.